A general counsel has seen contract reviews that recite what is typical in the market and ignore what her own team has decided to accept. She asks how a review of a vendor's paper stays tied to her company's positions.

In Anthropic's claude-for-legal repository, the commercial-legal plugin's vendor-agreement-review skill has a checklist of quality checks to pass before a review is delivered. Its first two items address her concern. The first requires that the team's playbook, its recorded contract positions, was loaded and quoted, "not generic market positions". The playbook lives at this path:

```
~/.claude/plugins/config/claude-for-legal/commercial-legal/CLAUDE.md
```

The second item reads "Deal-breaker checked first". The review memo has its own "Deal-breaker check" heading, marked either clear or present, which sits above the issues grouped by severity. The first item matches the skill's purpose, which is to read an agreement against the playbook the team actually uses.